**`/resume` for SSH hosts has no configuration key**

`/resume`, the Claude Desktop command that continues a Claude Code session saved on a Linux or macOS SSH host on Amazon Bedrock, has no configuration key of its own. Users get it when Claude Desktop updates (6.28899.6 or later), wherever its conditions hold. Among those conditions, the device sends requests straight to Amazon Bedrock, `sshHostProgramsPreinstalled` is unset or `false`, the Claude Code engine has a credential on the host, and any managed settings on the host hold the session to Amazon Bedrock.